Staff at a marketing firm type a fresh campaign name into a free-text label on each Claude project. One morning Ingrid's automation submits another new name and receives a 400, even though the label has never restricted its entries.

The Claude API's beta project tag error `too_many_unlisted_tag_values` covers this. A tag key, the API's term for the label, that accepts any value still has a limit on how many different values it can hold that are not on its list, and this key has reached it.

Ingrid has three ways forward. She can use a value the key has had before. She can use another tag key. Or she can have an owner switch the key to a list in claude.ai's settings and add the value to that list. The error's `details` object is `BetaTooManyUnlistedTagValuesErrorDetails`.